`code_execution_20260120` is the Claude API tool that, paired with an upload through the Files API, offers an alternative to placing a data file in the model's context for aggregate questions. Anthropic compared the two approaches on August 19, 2026, with 25 questions over a 1,862-row CSV. The in-context approach could not complete at the default thinking setting. With thinking disabled, output capped at 4,000 tokens, and no prompt caching, Claude Sonnet 5 averaged 26.7% correct with the data in context.